`allowed_hosts` controls the hosts a `limited` Claude Managed Agents (beta) environment opens, but it has no bearing on resources you attach. Files, memory stores, and GitHub repositories that are attached stay available to the agent regardless of the list's contents. An environment allowing only `help.example.com`, for instance, still lets the agent use an attached file or memory store.